**Where do I ask for help with an MCP bug, and what should I include?**

*I've read my logs, tried the MCP Inspector, and gone over my config and environment. My Model Context Protocol (MCP) problem is still there. Where should I report it, and what will people want from me?*

MCP has two support channels, both on GitHub:

- Issues: https://github.com/modelcontextprotocol/modelcontextprotocol/issues
- Discussions: https://github.com/modelcontextprotocol/modelcontextprotocol/discussions

Whichever you use, provide four things: excerpts from your logs, your configuration files, the steps that reproduce the problem, and details about your environment. Sanitize the logs and protect credentials before you share them, for example an API key set under the `env` key in `claude_desktop_config.json`.